**`ANTHROPIC_AUTH_TOKEN` takes precedence in the probe**

`ANTHROPIC_AUTH_TOKEN` is one of two credentials accepted by `drop_block_probe.py`, the first-party Python script that tests preserved thinking (the Claude API check that a `thinking` block still matches the conversation that produced it). The script presents this token to `/v1/messages` as a bearer token. Its alternative, `ANTHROPIC_API_KEY`, travels in the `x-api-key` header. Either variable works alone. When both are present in the environment, the token is the only credential on the request and the API key is not sent.